**One presentation, several source documents**

Amara coordinates programs at a food bank and is preparing the annual update for donors. Her material is scattered: a research report on local need, an export of distribution numbers, and an internal analysis written by a colleague. She has all three open side by side and is stitching them together manually.

File upload in Claude for PowerPoint is useful in exactly this case, when a presentation is built from multiple source documents. Amara uploads her files using the plus button in the add-in. Claude then pulls the relevant information from the documents into properly formatted slides. She can spend her time deciding what the donors need to hear while Claude handles slide generation and layout.